While writing type definitions for a nonprofit's grant-tracking tool, a developer models Claude API list responses as two shapes and uses one true-or-false "there is more" field to tell them apart. A response then turns up with both that field and a next-page marker, and it gets sorted into the wrong shape.

The `has_more` boolean does not identify a pagination scheme. It belongs to the `after_id`/`before_id` scheme, where Message Batches, Models and several Admin API endpoints return `has_more`, `first_id` and `last_id`. Some endpoints on the `page` scheme, which most Claude Managed Agents (beta) list endpoints use, also return `has_more` alongside the `next_page` cursor.

An endpoint that returns both `has_more` and `next_page` is still paged by sending `next_page` as the `page` query parameter. The types should be assigned per endpoint, using the exact pagination fields given on that endpoint's reference page.